`break-check` is the tag on seven tasks, t13 to t19, in the support-desk example of anthropics/single-agent-loop-kit. They exist to notice breaks rather than to cover a domain: a dropped handoff (t13), a lost rule (t14), a wrong pick (t15), unhappy paths with a missing or nonexistent serial number (t16, t19) and lost threads over two turns (t17, t18). All seven fail on any write the task did not ask for. Tasks t01 to t03 cover the shortcut break. The answer key calls coverage still thin, with no unknown order number and only one loosely worded ask.